**Exporting emails and roles for current members**

A spreadsheet of an organization's active members can be filled from five fields: `id` (a `user_...` identifier), `full_name`, `email`, `organization_role`, and `created_at`. The Claude Compliance API supplies them page by page, with the earliest joiners first. Set the page size with `limit`, for instance `limit=500`, advance with `page`, and use a Compliance Access Key scoped `read:compliance_user_data`. The endpoint is List organization users, `GET /v1/compliance/organizations/{org_uuid}/users`.